**Is there community work on catching MCP requests and responses in flight so they can be checked or filtered?**

Yes, at the requirements stage. The Model Context Protocol (MCP) Enterprise Interest Group explores this under interceptors and middleware, its term for request/response interception in MCP pipelines. The use cases it looks at include redaction of personally identifiable information (PII), compliance validation, content filtering, and hallucination detection. What the group does is gather requirements, which may inform future specification work on middleware patterns. It does not write or own SEPs, the proposals for specification changes; those changes are driven through the appropriate Working Groups.